**Q: A colleague said MCP tunnels are generally available and that one guide covers both Claude Platform and Claude Enterprise. True?**

Neither claim holds. On Claude Platform, MCP tunnels are a research preview feature, and you have to request access through the form at https://claude.com/form/mcp-tunnels before you can try them. Claude Enterprise has its own separate documentation, "MCP tunnels in Claude Enterprise", so use that if Enterprise is your product.

The feature connects Claude to a private MCP server while nothing on your side listens on a public port. In the Claude Platform quickstart, for example, a sample server running under Docker Compose becomes reachable from Claude at `https://echo.<your-tunnel-domain>/mcp` once the tunnel stack is up.